**Onboarding memo: who owns each name in our Claude code**

Welcome to the macOS team. These lines set up most of our Claude calls, and they mix names from two companies:

```swift
let model = ClaudeLanguageModel(name: .sonnet5, auth: auth)
let session = LanguageModelSession(model: model, tools: [FindRestaurantsTool()])
```

`ClaudeLanguageModel` comes from Claude for Foundation Models, the Swift package from Anthropic that conforms Claude to the `LanguageModel` protocol of Apple's Foundation Models framework. Its home is https://github.com/anthropics/ClaudeForFoundationModels. Go there to read the source, to try the runnable example, or to search the issue tracker.

`LanguageModelSession` is Apple's type. So are `Tool`, which `FindRestaurantsTool` conforms to, `Transcript`, and the `@Generable` annotation. Questions about them are answered at https://developer.apple.com/documentation/foundationmodels, along with the rest of the framework surface.

Underneath both sits the Messages API, which receives the app's requests. The Claude API reference describes it.

Reading that third reference can mislead a newcomer, because it describes features that our Swift code cannot reach. Apple's provider protocol sits between the session and Claude, and the package passes along only those Messages API capabilities that the protocol can express. When you find an appealing feature in the Claude API reference, check whether Apple's protocol has a counterpart before you plan work around it.

Keep the release status in mind when you estimate work. Apple Foundation Models support on the Claude API runs through the Messages API in beta, and that status applies to all models, so switching models does not change it. We build with Xcode 27 (beta) against macOS 27 (also beta), and the package's APIs might change before the beta ends.